**Where `(empty)` and `Clicked.` come from**

Two short texts can show up in results from the browser toolset, which is in beta in the Anthropic Python and TypeScript SDKs. A confirmation such as `Clicked.` follows an action like `left_click`, whose driver method returns nothing or a single line; that line, if present, comes next in its own text block. The text `(empty)` stands in for an empty string. It comes from the driver methods whose string result Claude otherwise reads directly: `find`, `read_page`, `get_page_text`, `read_console`, `read_network` and `javascript_exec`.